An engineer writing a typed example for the Anthropic Ruby SDK wants to know whether the model stopped because it asked to call a tool. He writes `message.stop_reason == :tool_use`, and the type checker rejects the line. In Sorbet-checked files, such as the repository's typed examples, Sorbet reports that expression as an error because it sees an always-false comparison.

The cause is how the `anthropic` gem types its API enums. Sorbet has no literal types, so the SDK declares enums as branded `Symbol` aliases and supplies constants for the values, such as `Anthropic::StopReason::TOOL_USE` and the `Anthropic::Models::AnthropicBeta::*` family. Comparing against the constant is the way through:

```ruby
# An error in a Sorbet-checked file:
message.stop_reason == :tool_use

# Compare against the constant instead:
message.stop_reason == Anthropic::StopReason::TOOL_USE
```